Moving from one client's workspace to another in Anthropic's ai-governance-legal plugin (claude-for-legal repository) comes down to rewriting one line. In the practice-level CLAUDE.md, the plugin's practice profile, that line becomes:

```
Active matter: <slug>
```

Before the edit, Claude is told to check for `matters/<slug>/matter.md`; if no such file is there, it suggests creating the matter with `/ai-governance-legal:matter-workspace new <slug>`. After the edit, the user sees a summary of matter.md as a check that the correct matter was chosen. This sequence is the `switch` subcommand of the matter-workspace skill, run as `/ai-governance-legal:matter-workspace switch <slug>`.